The volunteer coordinator of a food bank has a sign-up form built in Form.io. It collects names well enough, but she wants more to happen after someone submits: a confirmation email should go out, and the entry should also be saved into a second form.

In Form.io, this kind of behavior belongs to actions, the server-side behavior layer that powers email notifications, authentication, webhooks, role assignment and form-to-form saves. Her confirmation message is an email notification, and copying the entry into another form is a form-to-form save, so both requests are action configuration.

The Form.io plugin for Claude includes a skill for this, formio-actions, which is a deep reference for configuring Form.io actions. She gets it by adding the plugin through "Add to Claude" on its marketplace listing.